**This is my first month-end close. What's the difference between accruals and deferrals in the finance plugin's list of adjustments?**

The financial-statements skill in Anthropic's knowledge-work-plugins repository lists them as the first two of eight common period-end adjustments. Accruals record expenses that have been incurred but not yet paid, and the skill's examples are accounts payable (AP) accruals, payroll accruals and interest accruals. Deferrals adjust prepaid expenses, deferred revenue and deferred costs for the period. The third item on the list is depreciation and amortization, booked periodically from the fixed asset and intangible schedules. According to the skill, qualified financial professionals should review all statements before use in reporting or filings.